A drug is stepped down from 100% of its starting dose to 75%, then to 50%, and after that it is discontinued (0%). Those four steps are labelled Level 0 (the starting level), Level -1, Level -2 and Level -3. Sample figures of 200 mg, 150 mg and 100 mg appear beside the first three only as placeholders, not as doses for any particular drug. This ladder is the template dose level table for Section 6.2 in the clinical-trial-protocol skill, part of the anthropics/healthcare GitHub repository from Anthropic.